Before pulling from Infor M3 in Claude for Manufacturing, Claude is told to read `shared/erp-connectors.md`, which maps each input to an M3 call and records what M3 does not provide. The ERP connector, whether Infor M3 or NetSuite, supplies inventory positions, purchase orders and suppliers, production work orders, sales orders and the item/part master. The skill in Anthropic's plugin that lists these inputs is `data-consolidate`.